**Q: How do messages between Claude Code teammates actually travel, and can one silently vanish if my disk fills up?**

A full disk doesn't cause a silent loss. In experimental agent teams, each agent has a mailbox stored as a JSON file:

```text
~/.claude/teams/{team-name}/inboxes/{agent-name}.json
```

Claude Code reports a message as sent only when the write to the recipient's file succeeds. That holds for plain text and for structured protocol messages such as plan approvals and shutdown requests. If the write fails, say because the disk is full or the mailbox directory isn't writable, the sending agent receives an error and nothing is sent.

On the reading side, Claude Code validates every entry. Entries that don't match the message format are reported as errors and removed from the file, and the valid messages are still delivered.